**System messages for tool changes**

A system message, a `role: "system"` entry in `messages`, is where tools should be added or removed during a conversation with a Claude model that has preserved thinking, such as Claude Fable 5.2. Editing `tools` itself alters the content preceding existing thinking blocks and fails the prefix check. The advice applies to code that adds a tool, removes one, rewords one, or gains tools when an MCP server connects. In all four situations, `tools` should stop changing once the conversation is under way.